Amara's team publishes an MCP server for bike-share data. Client developers email her asking for credentials, and when she let clients sign themselves up, her database filled with short-lived entries she could not trace to anyone.

Model Context Protocol proposal SEP-991 (created 2025-07-07, Final, kept as a historical record; the current specification is authoritative) offers OAuth Client ID Metadata Documents for this "no pre-existing relationship" problem. Her emails are pre-registration, which needs coordination. The self-signup is Dynamic Client Registration (DCR), which makes servers manage a registration database.

With a metadata document, the client's ID is an HTTPS URL to its JSON description, acting as both identifier and trust anchor. Clients publish metadata and servers consume it without coordinating. Amara sets her own trust criteria without requiring client changes, and URLs stay stable and auditable, unlike DCR's ephemeral IDs.